Fast mode entered research preview for Claude Opus 4.6 on February 7, 2026. Set through the `speed` parameter of the Claude API, it generated output tokens significantly faster, up to 2.5x as fast. Two conditions came with the launch: the feature carried premium pricing, and access at that point was through a waitlist.